The nextflow-development skill's troubleshooting reference, from Anthropic's bio-research plugin, covers two setup failures in nf-core RNA-seq runs. When the STAR index fails, it suggests either more memory or a pre-built index:

```bash
--max_memory '64.GB'
--star_index /path/to/star/
```

When strandedness detection fails, it says to specify the value explicitly, as in `--strandedness reverse`. The common values are `forward`, `reverse` and `unstranded`.